**What can someone do with a leaked setup token for a Claude Enterprise MCP tunnel? I'd planned to keep ours for future upgrades.**

Whoever holds the token can add a certificate authority (CA) to the tunnel or revoke one, and that stays true until the token is revoked or expires. The token lets the setup component add its CA through the tunnel certificate API, which is in beta.

Keeping it gains you nothing, because a running install doesn't need the token, and later upgrades and syncs work without its Secret. With the **Setup token** option, ask an Owner to revoke it as soon as setup passes. The Owner does that under **Setup tokens** on the tunnel's page in claude.ai.